Anthropic has just approved Nadia's platform to read its lists of qualifying organizations, and she wants a quick check from her terminal before writing any application code. She has an API key and a version ID beginning with `elst_`.

The Claude API's Get Eligibility List endpoint, in beta, reads one version of an eligibility list: the organizations that Anthropic has determined meet the definition in one of its policies. Nadia sets `ELIGIBILITY_LIST_ID` and `ANTHROPIC_API_KEY` in her shell and runs:

```bash
curl https://api.anthropic.com/v1/user_profiles/eligibility_lists/$ELIGIBILITY_LIST_ID \
    -H 'anthropic-version: 2026-10-21' \
    -H 'anthropic-beta: platform-efs-attestation-2026-11-05' \
    -H "Authorization: Bearer $ANTHROPIC_API_KEY"
```

The version ID goes in the URL path, the API key travels as a bearer token in the `Authorization` header, and the other two headers set the API version and the beta. A 200 response returns a `BetaEligibilityList` object. Platforms without Anthropic's approval cannot make this call.